**Four architectural properties of Zoom Windows Meeting SDK controllers**

A controller is the object through which a program uses one meeting feature, such as audio, chat or recording. The SDK architecture guide in the Zoom plugin of anthropics/knowledge-work-plugins describes four properties of the design.

*One instance per feature.* Each controller is a singleton reached through `meetingService`, the meeting service object. Repeated calls to a getter yield an identical pointer, so any part of a program can fetch a controller when it needs one instead of receiving it as a parameter.

```cpp
IMeetingAudioController* ctrl1 = meetingService->GetMeetingAudioController();
IMeetingAudioController* ctrl2 = meetingService->GetMeetingAudioController();
// ctrl1 == ctrl2 (same pointer)
```

*Events arrive through observers.* After `audioCtrl->SetEvent(new AudioEventListener())`, the SDK stores the listener and calls its methods as events happen; developers do not call them. The guide states that the SDK manages the listener's lifecycle, and it advises allocating with `new` and letting the SDK clean up.

*Two kinds of method.* Actions change state, as `audioCtrl->MuteAudio(userId, true)` and `chatCtrl->SendChatTo(L"user", L"hello")` do. Queries return information, as in `audioCtrl->IsAudioMuted(userId)` and `participantsCtrl->IsHost(userId)`.

*Availability depends on the app.* What a program may use varies with its SDK app type, and some features need specific permissions. Recording, for instance, requires a special SDK app type, so the guide tests before it starts:

```cpp
IMeetingRecordingController* recordingCtrl = meetingService->GetMeetingRecordingController();
if (recordingCtrl) {
    SDKError canRecord = recordingCtrl->CanStartRawRecording();
    if (canRecord == SDKERR_SUCCESS) {
        recordingCtrl->StartRawRecording();
    } else {
        // Not available (wrong app type, insufficient permissions)
    }
}
```